A first-year associate at an investment firm spends her early weeks guessing at how things are done there, while her manager loses afternoons going over her drafts line by line. Anthropic's guide "The AI investment firm" says that skills change this for both of them. A skill is a set of instructions, written by senior people, that Claude follows much like an employee would. Because skills encode the firm's best practices, junior employees don't have to start from zero. Senior employees, in turn, spend more of their time on judgment calls and coaching than on checking junior work. In the associate's case, she would work from the methods that senior colleagues had written down, and more of her manager's hours would go to coaching her and to decisions that need judgment.